**My dashboard has a panel for each subagent in a Claude Managed Agents session. How do I get live text into those panels?**

Open each subagent's own thread stream and opt in to previews there. In Claude Managed Agents, event deltas (the beta feature that previews text during generation) for a subagent appear on the thread stream belonging to that subagent:

```text
GET /v1/sessions/{session_id}/threads/{thread_id}/stream?event_deltas%5B%5D=agent.message
```

The session-level stream, `GET /v1/sessions/{session_id}/events/stream`, takes the same `event_deltas[]` parameter. Because the opt-in is per stream connection, adding it to the session-level stream doesn't enable it on your thread connections. Each panel's connection needs its own parameter. The `%5B%5D` is the percent-encoded form of `[]`, which a shell would otherwise read as a glob pattern in an unquoted URL.